Following his notes from an earlier project, an engineer at a ferry operator generates an `sk-ant-oat01-...` key in the Console for the process that will run a timetable agent's scripts. This time, though, the company uses Claude Platform on AWS, and that key is the wrong credential.

Claude Managed Agents (beta) supports `self_hosted` environments on Claude Platform on AWS, meaning a worker on the company's infrastructure executes the tools. Console-generated environment keys don't work against the AWS endpoint. The worker authenticates in one of two ways: AWS IAM (SigV4), or an API key generated in the AWS Console. The engineer also attaches the managed policy `AnthropicSelfHostedEnvironmentAccess` to the worker's principal. One limit applies to the timetable sessions: a memory store attached to a self-hosted session on this platform is rejected at session create.